For twenty minutes, the developer of a veterinary appointment assistant has clicked through the settings of her clinic group's direct Anthropic account, hoping to find a button that attaches it to their AWS account. That button doesn't exist. Claude Platform on AWS is the Anthropic-operated Claude API platform, accessed and billed through AWS, and it offers no in-place conversion. An existing Anthropic organization, such as her first-party Claude API organization, can't be turned into a Claude Platform on AWS organization.

She should plan the work as a cutover to a second, new organization. The first step is to create it: open the AWS Console, go to the **Claude Platform on AWS** service page and click **Sign up**. After that she recreates workspaces and access in the new organization and points the appointment assistant at it.